**I tried making a custom connector in Claude Tag pointing at `api.anthropic.com` with our API key, and it won't save. Did I format the host wrong?**

The format isn't the problem. Claude Tag doesn't let you save a connector when its **Allowed websites** list, the hosts a credential may be sent to, includes any `anthropic.com`, `claude.ai`, or `claude.com` host. `api.anthropic.com` falls under that rule, so the connector can't be saved while that host is listed. If the connector is meant for a different service and one of these hosts ended up in the list alongside the service's own API host, remove it and keep only the service's host.